A travel-booking assistant's developer has run the company's agency clients through eligibility criteria that Anthropic approved in writing. Some agencies pass. She plans to mark those for zero data retention (ZDR) on Claude Platform and write off the rest.

Two details shape the work. When she marks end customers (the platform's own customers) who meet the approved criteria, she sets the type to `policy`. Each one she marks needs a user profile.

The agencies that missed the criteria aren't settled yet. They should be checked against Anthropic's eligibility list too, because an end customer on that list is eligible if it has a direct agreement with the platform. She therefore runs a second pass over the remaining agencies using the list before treating any of them as ineligible.